Three weeks after a long planning call, a construction project manager cannot remember who agreed to follow up with the supplier, or whether the team settled on the revised delivery date. The answers are somewhere among meetings, chat messages and shared files.

Zoom Agentic Search is described as handling this kind of retrieval. Its Claude Marketplace listing, under the heading "Surface what's buried," says it can find decisions, action items, and other work context buried deep in meetings, chats, and documents. A decision here would be the agreed delivery date; an action item would be the supplier follow-up and its owner. The manager would ask about either one directly within Claude, since the product is powered by Claude and delivers its answers there.